A marketing lead, Ingrid, has built a campaign workspace in Claude Cowork and keeps emailing its instructions to teammates. Two copywriters need to change things in it, and her director only needs to look.

Project sharing handles this on Team and Enterprise plans. Cowork projects share the same way as projects in Claude: Ingrid can give people in her organization "Can view" or "Can edit" access. The copywriters get "Can edit" and the director gets "Can view". When the campaign ends, she can change or remove that access.

Group sharing also exists, in beta for Enterprise plans. One limit depends on the kind of project: those on the new version of projects (beta) can't be shared, so Ingrid's plan works only if the campaign workspace is a classic project.